**The `mcp-tunnel` directory name on a shared host**

`mcp-tunnel` is the directory name that the reference Docker Compose deployment of a Claude Enterprise MCP tunnel uses, created with `mkdir -p mcp-tunnel/config && cd mcp-tunnel`. If the Linux host already runs a tunnel stack from a directory with that name, the new install needs another install name. Reusing the name replaces the existing stack's containers and can overwrite its files.